# Matching drill: six numbers from the self-hosted Claude Managed Agents 0.20.0 upgrade

Match each number to what it describes, then read the answers.

**Numbers:** 1 minute, 10 minutes, 7 days, 140 MB, `1Gi`, `64000`

**Answers**

**1 minute** is how long an event stream stays open after a single sign-on token expires, a behavior that began after 0.17.0. The turn continues and the client sees no error. It should reconnect with a fresh token and list past events to fill the gap.

**10 minutes** without an event closes a stream in releases after 0.16.0. Operators coming from 0.16.0 or earlier raise `limits.event_stream_idle_timeout` until their clients reconnect and list past events.

**7 days** of idleness is how long a session's `/workspace` usually stays on a Docker Compose host upgraded from 0.16.0 or earlier. Leave disk space for it, or set `CMA_SANDBOX_WORKSPACE_KEEP` in `.env` to something shorter, such as `3d`.

**140 MB** is roughly the event data from 10,000 turns. When upgrading from 0.16.0 or earlier, a session holding hundreds of megabytes of events can end permanently unless you raise `limits.max_event_read_bytes` past its size and add server memory.

**`1Gi`** is the value for `egress.gateway.resources.limits.memory` on Kubernetes. On an upgrade from 0.17.0 or earlier, set it if you pass `--reuse-values` or if the sandbox values file has a lower limit. Below that, the egress gateway can run out of memory and cut off sandboxes.

**`64000`** is the `max_tokens` value to put under `models.settings` for `claude-opus-4-6` and `claude-opus-4-7`. It's needed only when upgrading from 0.16.0 or earlier and a model gateway or Amazon Bedrock refuses or throttles requests for 128,000 output tokens.